**Q: In the Anthropic C# SDK, `Aggregate()` hands back its result as soon as `message_stop` arrives, right? I'm timing streamed responses on that assumption.**

That assumption is out of date. Version 12.56.0 of the Anthropic C# SDK, released on 2026-10-14, changed the moment at which `Aggregate()` returns. It now returns when the response body ends, not when the `message_stop` event arrives. The same change applied to `CollectAsync`, so both methods use the end of the body as their finishing point.

For your measurements, on 12.56.0 or later the time until `Aggregate()` or `CollectAsync` returns runs to the end of the response body. If you compare timings across an upgrade that crosses 12.56.0, remember that the two sets of numbers stop at different points.